HumanLayer's MVP (minimum viable product) was built by Dexter Horthy in August 2024. He described it as "an agent that would coordinate with humans in Slack and could do basic cleanup, like dropping any table that hadn't been queried in 90+ days." Because the team wasn't comfortable with an AI application running raw SQL unsupervised, they wired in basic human approval steps. Horthy demoed it to startups across San Francisco and won his first paying customers.